**Found a bug? One event ID went through the handler twice**

*I added logging to Anthropic's Python reference loop for custom tools on Claude Managed Agents (beta). The dedupe set seems to leak.*

That behavior is intended. The loop reads both the session history and the live stream, and it filters the overlap by event ID. An ID joins the `seen` set only when the event has `processed_at`:

```python
if event.id in seen:
    return
if event.processed_at:
    seen.add(event.id)
elif event.type == "user.tool_confirmation":
    return
```

An event that is still queued has no `processed_at`, so its processed copy is handled when it arrives, and later copies are skipped. Queued `user.tool_confirmation` events get no handling at all, since the server can still drop them. The loop requires Python 3.11+ and `anthropic` 2.19.0+.